The `tools` array is managed in one of two ways under preserved thinking, the Claude API check that ties `thinking` blocks to the conversation before them on models such as Claude Fable 5.2. A small fixed set is declared completely before the first request, with `defer_loading: true` on anything that may not be ready, then stored as sent and replayed. A large catalogue that the model will mostly never use omits not-yet-enabled tools, appending each as deferred, with a `tool_addition` block (beta `mid-conversation-tool-changes-2026-07-01`), on the turn it becomes available. When the tool search tool is present, unavailable tools always stay out.